**Q: Do I have to run a separate MCP server process just to expose a couple of my own functions in a TypeScript Agent SDK app?**

No. `createSdkMcpServer()` creates an MCP server instance that runs in the same process as your application and returns a `McpSdkServerConfigWithInstance`. Only `name` is required. The optional fields are `version`, `instructions`, `tools`, `alwaysLoad` and `timeout` (which requires SDK v0.3.248 or later). `tools` is an array of definitions created with `tool()`.

```typescript
import { createSdkMcpServer, tool } from "@anthropic-ai/claude-agent-sdk";
import { z } from "zod";

const server = createSdkMcpServer({
  name: "my-tools",
  version: "1.0.0",
  tools: [
    tool("search", "Search the web", { query: z.string() }, async ({ query }) => ({
      content: [{ type: "text", text: `Results for: ${query}` }],
    })),
  ],
});
```